**Where keys go when installing cma-sandboxes**

A values file for the `cma-sandboxes` Helm chart in anthropics/anthropic-cli has no place for the environment key or for any private key, since no chart value carries them. You create two Secrets and one ConfigMap in the target namespace yourself, before the install, and the chart refers to them by name. The environment Secret is named through `environment.secretName`, the dispatcher's TLS Secret through `tls.secretName`, and the CA ConfigMap through `tls.caConfigMap`.